**Q: I'm tracing our dependency history, and a teammate says thinking support showed up in the Ruby SDK with the Claude 4 models. My memory says it was earlier. Who's right?**

Your memory is correct. The Anthropic Ruby SDK (anthropic-sdk-ruby) added claude-3.7 together with support for thinking in version 0.1.0-alpha.1, released on 2025-04-08. The Claude 4 models came later, in version 1.1.0 on 2025-05-22.

The 0.1.0-alpha.1 release brought other model and tool additions as well. It added a new Haiku model, introduced the `computer-use-2024-10-22` beta, and added support for disabling tool calls. Of these, the computer use addition was a beta, identified by that exact string.